`/eli5` is the slash command that invokes the eli5 community plugin from the GitHub repository anthropics/claude-plugins-community. The topic to explain is typed directly after the command, as in the example from the plugin's README:

```
/eli5 how does DNS work
```

Here the words "how does DNS work" are the topic. The plugin responds with an HTML artifact that explains it through big pictures and very few words. The hosting repository is deprecated, and plugins installed from its marketplace may stop loading.